**Q: I heard Anthropic added more Claude certifications. What changed, and how many are there now?**

A: On July 23, 2026, Anthropic announced that it was expanding the Claude Certification Program with three new role-based certifications, which brought the total to four credentials. The three new ones were Claude Certified Associate: Foundations, Claude Certified Developer: Foundations and Claude Certified Architect: Professional. They joined the credential that already existed, Claude Certified Architect: Foundations. Anthropic described the expanded set as spanning the full team a customer needs to deploy AI, with the certifications mapped to the four largest roles involved in putting Claude to use at a large enterprise.